Two things shape what automatic model selection does to a Claude Enterprise organization's costs, Anthropic says: the blend of work its people do and the models currently in use. Simpler workloads may lead to heavier use of Sonnet and Haiku, and more complex ones may raise the share handled by Opus. The statement concerns Auto, the model router introduced in December 2026 to pick among Claude Haiku 5.5, Sonnet 5.5, and Opus 5.5.